Usage from a ferry operator's timetable-notice script never shows up in the company's Google Cloud billing, although the developer exported every Google setting. The script calls Claude from the terminal with the `ant` command-line tool, which was installed a long time ago.

The installed version is the first thing to check. The company uses Claude Models on Google Cloud (Anthropic managed), the Anthropic-operated Claude API that is reached through a Google Cloud project and billed through Google Cloud Marketplace. Any `ant` release before 1.39.0 ignores the Google Cloud settings and may send requests to the Claude API instead.

The developer should upgrade to the latest `ant`, which means 1.43.0 or later. The `ant apply` command has its own version requirement, so a script that runs it needs that checked separately. After the upgrade, `ant auth status` should show `Google Cloud` as the active credential.